A network engineer put a gateway in front of his company's internal tools and connected it for Claude. When a product manager asks Claude for a report, Claude says it received a 401. He expected the HTTP 502 `injection failed` message that a colleague saw with an AWS role, so he suspects a different fault.

In Claude Tag's federated agent access, a refusal by a gateway shows up differently. When AWS, Google Cloud, or an authorization server refuses Claude's identity token, Claude reports `injection failed`. When a gateway refuses the token, the gateway's own response reaches Claude, so Claude reports the status that the gateway returned, usually 401 or 403. The 401 here is consistent with his gateway rejecting the token, so he investigates the rejection on the gateway's side.